**Q: The weekly summary Claude in Chrome made shows onboarding conversion way down. My meeting is soon and I don't want to present it without knowing why. Options?**

Stay in the same conversation and ask Claude to investigate before you share the report. Claude in Chrome can go back into the analytics tool and get more detail on a metric that looks off. A follow-up prompt could read:

```text
The onboarding conversion dropped from 78% last week. Can you go into Mixpanel and show me where in the flow people are dropping off? I need to understand this before the meeting.
```

That prompt names the metric, the earlier value and the tool to look in. Claude uses your logged-in Mixpanel session in Chrome to look at where people leave the onboarding flow.